# Design note: clocks to account for around a pause

Tooling that pauses and unpauses agents on a self-hosted Claude Managed Agents server has to consider several timers. Some measure how access winds down after the pause, and others keep advancing while the agent is paused.

## Access that winds down

| Channel | After the pause |
| --- | --- |
| Git transfers through the server | End within about 10 seconds |
| Egress gateway credentials | Can be sent for 1 minute |
| Egress gateway connections | Can stay open for 2 minutes |

Stopping the sandbox cuts these short. Waiting them out doesn't make a suspect sandbox safe, because one that still runs can regain Git and gateway access. The unpause procedure should stop every suspected sandbox beforehand.

## Workflow time limits

A workflow run that paused along with the agent doesn't resume when the agent does. It remains paused, and the time spent paused is charged against its time limit. Resuming it takes a message to the run's session asking the agent to resume it.

This creates a side effect. A run that ends after the unpause, such as by hitting its limit, can make the agent start a turn although no message arrived. Where that is unacceptable, end each session's runs first and wait for them to leave the list of open runs before unpausing.

## Idle limits

Idle time can accumulate through a pause. A session already past its idle limit can have `/workspace` removed soon after the agent is unpaused. An administrator resets the idle time by sending an update session request with no changes, once the agent is `paused` and just before unpausing.